System prompt or user turn? On Claude Sonnet 5.6, a request for a direct answer with no preamble belongs in the system prompt. The user turn holds context reminders, and it holds clear instructions against unwanted refusals, which usually suffice. It also carries continuations, for example "Your previous response was interrupted and ended with `[previous_response]`. Continue from where you left off." Each of these placements replaces a prefill (a final assistant turn written by the caller), which Claude Sonnet 5.6 rejects with a 400 error.